**Briefing the firewall team before a tunnel install**

*Our network group won't approve anything without details, and honestly I don't know what to tell them. What do they need to review for an MCP tunnel in Claude Enterprise?*

Give them three topics: hostnames, ports, and forward proxy settings. Those are what the network requirements for a Claude Enterprise MCP tunnel cover, and the specifics are in the [Network requirements](https://platform.claude.com/docs/en/agents-and-tools/mcp-tunnels/claude-enterprise/network-requirements) reference.

Mention two related limits on how the tunnel's own proxy reaches your MCP servers. It connects over IPv4 only. It also connects only to addresses in an allowed range, by default the RFC 1918 private ranges, and logs `IP validation failed` for any other. You can allow another address range.